An engineer at a hotel booking company keeps a spreadsheet of the third-party software running in production. He is about to upgrade the components that let Claude Enterprise reach an internal room inventory server, and he wants exact identifiers for the row rather than a note saying "latest".

Anthropic publishes releases of MCP tunnels in Claude Enterprise with versions and digests. He can copy both from the Releases reference at https://platform.claude.com/docs/en/agents-and-tools/mcp-tunnels/claude-enterprise/releases.

Two sets of outbound connections matter on upgrade day. Helm, cluster nodes and Docker reach `us-docker.pkg.dev` or the company's own registry mirror on TCP 443. Verification before an install or upgrade uses cosign, which needs `us-docker.pkg.dev` and `tuf-repo-cdn.sigstore.dev` on the same port. The Migration guide covers upgrading a release: https://platform.claude.com/docs/en/agents-and-tools/mcp-tunnels/claude-enterprise/migration